The memory tool, which lets Claude keep files across conversations, is available on all Claude 4 and later models. Its status is stable on each supported platform: the Claude API, Amazon Bedrock, Amazon Bedrock (bedrock-runtime), Claude Platform on AWS, Claude Models on Google Cloud in both the Anthropic managed and Google managed forms, and Microsoft Foundry.